**Q: How does the outline tool in Anthropic's claude-for-legal law-student plugin handle things only my professor would stress, or exceptions it can't pin down?**

The outline-builder skill has a separate inline marker for each situation.

For areas where professor-specific emphasis matters and the skill can't know it, the outline shows `[CHECK CLASS NOTES — professor may have emphasized something here]`. That marker sends you back to your notes from class.

For a known exception whose detail is unresolved, it shows `[EXCEPTION UNCLEAR — casebook mentions an exception, find the rule]`. Here the exception is known to exist, and the marker asks you to find the rule. Both belong to the set of confidence markers that the plugin's content-generating skills use.